An analyst named Ife enters her password at the company login page, is accepted, and then lands on an error while being sent back. Safari says "this sign-in link has expired". Her teammate repeats the steps in Chrome and sees a Content Security Policy (CSP) error instead.

Both symptoms have one cause in Claude apps gateway sign-in. After a user authenticates, the identity provider (IdP) returns an authorization code to the gateway's `/oauth/callback` address. Here the IdP returned the code with `response_mode=form_post`, which auto-submits it cross-origin by POST, and the callback fails.

The gateway requests `response_mode=query`, so the change belongs on the IdP side. Ife's administrator needs to make sure the IdP honors `response_mode=query` and stops answering with `form_post`.